# How to schedule the Linked billing refresh job

A back end that gives each Linked billing customer their own OAuth access token (Claude Platform OAuth, in beta) needs a recurring job around Anthropic's full refresh sample. These steps use the Python names.

1. **Pick an interval under 10 minutes.** `refresh_connection()` refreshes when the access token has less than 10 minutes left (`REFRESH_MARGIN_SECONDS = 600`). Calling it for each customer more often than every 10 minutes makes sure that a run falls inside that margin.

2. **Supply the storage.** Write `load_tokens()` and `save_tokens()` for your secret store.

3. **Share the lock.** The sample's per-customer lock doesn't reach other replicas, so add one that they all use.

4. **Handle waits yourself.** The sample reports a `429` or a `503` refusal from `auth.claude.com` as an error. Your job waits and sends again.

5. **Treat `RefreshOnHoldError` as final for that token.** It means the refresh token must not be sent again, and later calls for the customer raise it too. The record keeps `on_hold` and `hold_reason` for later diagnosis. When `new_tokens` is set on the error, only the write failed, and those are the tokens to store.

6. **Build a pause that covers every replica.** The sample doesn't include one. When a lost network connection, a `5xx` or a timeout made you stop refreshing a customer, `auth.claude.com` might have a fault. Pause the other customers and refresh just one. New tokens mean that the rest can resume. After `invalid_grant`, test a different customer. After any other result, stay paused and handle that result by its own rule.